A small team building a travel-booking assistant has two kinds of Claude traffic. Single Messages API calls write short hotel summaries, and Managed Agents sessions work through longer itinerary changes. Before choosing where to host, the lead wants to know where client-side requests of both kinds will show up in the team's traces.

Three platforms offer OpenTelemetry tracing in the Anthropic SDK for both the Messages API and Managed Agents: the Claude API, Claude Platform on AWS, and Claude Models on Google Cloud (Anthropic managed). On each of the three, both APIs are available for tracing with all models.

Picking any of them lets the SDK emit a span, the trace record of one operation, for each summary request and for each request the code sends to Managed Agents, such as a session event. The team registers a tracer provider before the first call, and its OpenTelemetry exporter forwards the spans.